If Claude's side panel, the area beside the conversation, holds other content such as a file or a view from another connector, a new MCP App view that supports only the larger display mode doesn't take over the panel. This applies to a view (one rendered instance of the app's UI, opened for a tool call) that lists `fullscreen` and omits `inline` in `availableDisplayModes`. Such a view waits in the conversation behind its card, the placeholder that Claude shows there for it.